A human-agent team, as taught in Claude Academy's course "Building Effective Human-Agent Teams," shares three things among its people and its AI agents: one roster, one set of artifacts and one working space. The roster lays out who does each job. Within this shared setup, human judgment is applied to the most important decisions.